Before a Google Cloud KMS key can pass verification as a customer-managed encryption key (CMEK) for Claude, it has to carry your Anthropic organization ID in a label. Take the ID, which is the UUID with no `org_` prefix, write it in lowercase, and put `anthropic-org-` in front of it. Set the value to `true`. Verification does not succeed without the result, which is called the organization label and has the form `anthropic-org-<ORGANIZATION_UUID>`.